**Is dropping effort on Claude Opus 5.5 basically the same decision as moving to Claude Sonnet 5.5?**

Both are tradeoffs that exchange cost for intelligence on the Claude Platform, but they operate at different scopes. Effort is a setting that shifts the balance of intelligence, latency and cost within a single model, so Claude Opus 5.5 at `low` is still Claude Opus 5.5. Model choice compares options across the Claude family, such as Claude Haiku 5.5, Claude Sonnet 5.5, Claude Opus 5.5 and Claude Fable 5.2, listed here from lowest to highest cost and capability. You choose both the model and the effort level for each request. When you weigh a model switch, compare cost per completed task, not cost per token.